**Loopio plugin for Claude: which tools deal with projects?**

Five of them. Two work at the level of Loopio projects:

- `list_projects`
- `create_project`

Three work on the entries inside projects:

- `list_project_entries`
- `create_project_entry`
- `update_project_entry`

Loopio's Claude Marketplace listing describes related capabilities: browsing projects, reviewing questions and entries, and saving refined answers to project entries straight from Claude. The plugin also has separate tools for the content Library and for answer generation. Loopio is an AI-powered RFP and proposal response platform, and an active Loopio subscription is required to use the plugin.